**`result` on `workflow_run.status_ended`: what shapes?**

It is a union on `type` with three shapes in Claude Managed Agents (beta), where the event marks the end of a dynamic workflow run:

```json
{"type": "completed"}
```

```json
{"type": "stopped"}
```

```
{"type": "error", "error": {"type": ..., "message": ...}}
```

Switch on `result.type` before reading anything else, because only the `error` shape has `result.error`, and `workflow_run.status_ended` has no top-level `error` field. The `message` is a short server-written sentence with no content from the run, so it is safe to log. The set of `result.type` values can grow; treat an unknown value as a run that ended some other way.